**Why a host cannot key MCP skills by name**

Two skills obtained through the Model Context Protocol (MCP) Skills extension might both be named `code-review`, since names serve as labels and carry no guarantee of uniqueness. A host application that registers, approves or caches a skill MUST therefore retain which server it came from and its URI. That combination of originating server identity and skill URI is what the extension defines as the skill's identity.